**Q: I came across something called earnings-preview in Anthropic's financial-services repo. What is it for?**

It is a skill, a `SKILL.md` file of workflow instructions for Claude, that belongs to the earnings-reviewer agent plugin in the `anthropics/financial-services` GitHub repository. The skill builds pre-earnings analysis with estimate models, scenario frameworks and key metrics to watch. You use it before a company reports quarterly earnings, to prepare positioning notes, set up bull/bear scenarios (an optimistic case and a pessimistic case) and identify what will move the stock. The repository's README says that its agents draft analyst work product for review by a qualified professional and do not make investment recommendations, so a preview is a draft staged for human sign-off.